**`disableAutoUpdates`**

`disableAutoUpdates` is a Boolean policy key for Claude Desktop that disables automatic updates. Its default is false. Team and Enterprise administrators should set it when their mobile device management (MDM) tool manages Claude Desktop versions. Leaving it unset lets the app update itself after a one-time provisioned install. On the Enterprise plan, the control is also available in Organization settings (beta).